**How did Anthropic categorize the local tools feature for Claude Code cloud sessions in its changelog? I believe it was filed under individual accounts.**

Yes, the account type is listed as Individual. The Claude changelog entry dated November 30, 2026, "Local tools are now available in Claude Code cloud sessions," also gives the surface as Desktop and the department as Engineering. The feature lets cloud sessions work with files and run commands on your computer while the Claude desktop app is open and connected there. The entry is labeled Beta, and it names Pro, Max, and Ultra as the plans in the research preview.